Members of an Anthropic organization come back from the Claude Admin API in pages, and C# code can cross the page boundaries with asynchronous iteration instead of manual requests. Two pieces are involved in SDK releases from August 26, 2026 on. The request itself uses PascalCase names and a target-typed `new()` for its parameters:

```csharp
client.Beta.Organization.Users.List(new() { Limit = 10 })
```

The loop `await foreach (var u in page.Paginate())`, where `page` is the page that the request returned, then auto-pages through the members.